**My agent is decent at everything but knows nothing about how our finance team does a month-end close. Which feature teaches it that?**

Use a skill. In Claude Managed Agents (beta), skills are reusable, filesystem-based resources that give an agent domain-specific expertise: workflows, context and best practices. They are what turns a general-purpose agent into a specialist. Your closing procedure, the background needed to follow it and the team's preferred practices all fit that description.

You don't have to trigger the skill on each request, because the agent uses skills automatically when they are relevant to the task at hand. Make it available by attaching it through the agent's `skills` array, or by loading it from a GitHub repository mounted on the session.